**Q: Got `claude.ai rejected the session token` in Claude Code. Typed `/mcp reconnect <server>`, it said the reconnect succeeded, connector still dead. What gives?**

Order matters: sign in first, reconnect second.

```text
/login
/mcp reconnect <server>
```

You can also do the second step from the `/mcp` panel. Reconnecting a claude.ai connector before you sign in again leaves it in the same state, because claude.ai is still rejecting the token from your Claude Code login.

The success message misled you because the two reconnect routes report differently in that situation. The **Reconnect** option in the `/mcp` panel says `your claude.ai session token was rejected`. The typed `/mcp reconnect <server>` form reports a successful reconnect even though the token is still rejected.